The transparency log for Access Transparency (beta, read via Anthropic's Compliance API) has a narrow claim: whatever Anthropic committed to it has not changed since. It offers no proof that every access was recorded, and no proof that a recorded event describes the access accurately. Using it also leaves Access Transparency itself as it was, with no change to what the feature covers or to when events arrive.